# How to Draft a Document Request in `guide` Mode with `client-letter`

These steps apply to a law clinic student using the `client-letter` skill from the legal-clinic plugin in Anthropic's anthropics/claude-for-legal repository. They assume the pedagogy posture, the supervisor's setting for how much the student drafts, is `guide`, which is the default.

1. **Run the command.** Enter `/legal-clinic:client-letter doc-request`. The skill has Claude load `~/.claude/plugins/config/claude-for-legal/legal-clinic/CLAUDE.md` for the clinic's plain-language standards, supervision style and contact information, then match the request to its template.

2. **Read the structure and checklist.** In `guide` posture, Claude is told to supply these instead of a finished letter. The checklist covers required elements, plain-language targets and the sign-off required by the student practice rule.

3. **Draft each section yourself.** The document request template has four parts:
   - A list of the documents needed, such as "Your lease agreement" or "The notice you received from your landlord."
   - How to deliver them: drop off at the clinic, email, or bring to the next appointment.
   - A send-by date. Where a deadline exists, the letter gives the reason, for example "We need these by [date] so we can file your answer before the court deadline."
   - An invitation to call the clinic if the client lacks some documents or isn't sure what is meant.

4. **Use the feedback.** The skill asks Claude to comment on register, reading level, required elements and anything you left out. Claude offers to fill a section only after you have tried it once.

5. **Expect a labeled draft.** The skill's workflow includes a plain-language check and ends with output carrying an AI-assisted label and supervision routing.